**Bright Data plugin: skills**

The Bright Data plugin for Claude Code organizes its abilities into skills that span web scraping, search, structured data feeds, a guided scraper builder and access to MCP tools. Its Claude marketplace listing gives two different counts for them. The description says the plugin "provides 9 skills", while the tagline at the top of the listing ends with "7 skills".